**Q: We're starting coverage on a company that just reported. I figured I'd use the earnings-analysis skill from anthropics/financial-services for our first note. That should work, shouldn't it?**

No, the skill excludes that case. If a company is not already covered, `earnings-analysis` says an initiation is needed first, and a request for an "initiation report" belongs to a different skill. It also rules out a "flash note" or "quick take", which is a different format.

The skill is meant for requests such as "earnings update", "quarterly update", "earnings analysis", "Q1/Q2/Q3/Q4 results" or a post-earnings report, on a company already under coverage. One of its sample requests is "Create an earnings update for [Company] Q3 2024".